**How to respond when `patch_artifacts.py` refuses a record**

In the Claude Security plugin for Claude Code, the script `patch_artifacts.py` turns the working record `patches.json` and git's raw diffs into patch files and notes. When it refuses the record, it exits with code 1 and prints a message naming the field. The patch specification's rule is to correct the problem and rerun the script, and never to work around the refusal.

1. **Read the named field and find its unit.** Each unit in the record describes one finding.
2. **Check the basics.** The id must be well formed, the status must be a known one, and the id must be among those that `--prepare` laid out in `findings/`.
3. **Check `attempts`.** It must be present on written and declined units, must be a whole number, and cannot be 0 on a written unit.
4. **For a `patch_written` unit,** confirm that no claim is missing, that every claim is `CONFIDENT`, that `untested` and `attack_paths` are present, and that every attack path is set aside.
5. **For any attack path,** confirm that its kind is known and that it has text.
6. **For a declined unit,** confirm that it gives a reason.
7. **Check `confirmed`.** Only true or false is allowed. False is refused on a unit that is not declined and beside a `still_reachable` attack path.
8. **Check the diff.** A required `F<n>.diff` has to exist and contain a `diff --git` section.

The output location can also cause a refusal. The script writes only to a `patches/` directory inside a `CLAUDE-SECURITY-<timestamp>` report folder, which keeps a mistaken path from getting an arbitrary directory fenced with a `.gitignore`.